Before her team adopts a new tool, Hana, a DevOps manager, likes to map each recurring task to whatever will handle it. Reading about the Eksplane plugin in the Claude marketplace, which supports the Eksplane AWS/EKS platform, she counts six skills. `try-it` runs the platform without an AWS account, and `setup` installs it from a fresh checkout. `add-environment` adds an environment such as staging to an existing cluster, while `onboard-app` prepares an application to run on the platform. `review-plan` examines a Terraform plan before it is applied, and `deploy` applies changes and ships an application release. Her list now has one skill beside each stage, from first trial to release.